**Q: I'm the Greenhouse admin, not a recruiter. Is there anything in the Claude connector for my side of the work, like accounts, permissions and office lists?**

There is. The Claude marketplace listing for the official Greenhouse MCP server, which connects Claude to a Greenhouse recruiting workspace, has a group called "Organization setup." It splits into things Claude can manage and things Claude can look up.

Claude can manage users, job permissions, departments, offices and custom fields. It can look up roles, sources, referrers, email templates, close and rejection reasons, and pay inputs. So offices and job permissions fall under management, while email templates and pay inputs are described as lookups.